**Questions and answers: QuickBooks tools that disagree with their siblings**

*Which pairs of tools are involved?*
The QuickBooks report traps file in Anthropic's Small Business plugin covers two such pairs in Traps 6 and 7. One is the accounts payable (AP) aging summary and detail reports. The other is the payroll readiness check and the employee list.

*How does the AP detail report differ from the summary?*
`qbo_accounting_get_ap_aging_detail` gives every open bill and every credit its own row with the correct sign. `qbo_accounting_get_ap_aging_summary` presents figures with credits already subtracted.

*Can the summary at least be used to rank vendors?*
No. Trap 6 says the summary is "not a source for anything, including a ranking," since its per-vendor totals are net of credits. To answer what is overdue, what falls due this week, what one vendor is owed or who is owed the most, a skill adds up the detail rows itself, taking bills by due date and reporting credits separately as credits.

*What did the payroll disagreement look like?*
The two tools are answered from different places. For one company in the same minute they gave these results:

| Call | Answer |
|---|---|
| `qbo_payroll_get_employees` | `total_count: 50` |
| `qbo_payroll_get_company_payroll_readiness` | `has_employees: false`, `run_payroll_ready: false` |

*Is that simply missing payroll data?*
The file says it is not. Fifty employees were returned, and the readiness tool reported a state that the employee list disproves. A payroll source that comes back empty is a different failure, and the `payroll-prep` skill treats the two differently.